A platform engineer named Tomasz has an administrator key for his company's Claude organization. He plans to reuse it in a new script that manages federated sign-in settings, and he asks a colleague whether it will work.

It will not. The Federation endpoints in the Claude API's beta organization reference do not accept Admin API keys. Each of them requires an OAuth access token with the `org:admin` scope. The requirement covers every path under these two prefixes, for reads as well as writes:

```
/v1/organizations/federation_issuers
/v1/organizations/federation_rules
```

Even a plain listing call such as **GET** `/v1/organizations/federation_rules` falls under it. Tomasz has to obtain the token by running `ant auth login --scope org:admin` or through a workload identity federation (WIF) rule. The guide "Manage WIF with the Admin API" is the page that each endpoint's entry points to.